**One secret helper script for several MCP servers**

A single `oauth.clientSecretHelper` script can supply secrets for more than one `managedMcpServers` entry in Claude Desktop on 3P (third-party), as long as it can tell which server is asking. The app normally provides the entry's `name` in the variable `CLAUDE_CODE_MCP_SERVER_NAME`. Safe handling means double-quoting it, checking it against known names, and never handing it to another command.

```sh
if [ "$CLAUDE_CODE_MCP_SERVER_NAME" = "tickets" ]; then
  printf '{"clientSecret": "<secret>"}'
else
  exit 1
fi
```